**My hook says "allow", yet Claude Code still prompts**

*I assumed `permissionDecision: "allow"` overrides everything. Why do some calls still ask me, or get refused?*

An `"allow"` from a `PreToolUse` hook skips the permission prompt in many cases, but Claude Code keeps several exceptions. The prompt remains for actions that no permission mode auto-approves and for reads from network paths. Tools that an Agent SDK app marks `always_ask` still need approval, unless the permission mode approves the call. `AskUserQuestion` and `ExitPlanMode` need `updatedInput` returned together with `"allow"`. Finally, your deny and ask permission rules are evaluated whatever the hook returns, so check those rules when an allowed call still prompts or is blocked.